**Which URL differences break an MCP credential match**

`https://api.githubcopilot.com/mcp/` and `https://API.githubcopilot.com/mcp` count as the same MCP server in Claude Managed Agents (beta), as would a version that spells out the default port. Changing the path, using another subdomain, or adding a non-default port makes the addresses stop matching. The tolerance exists because the agent's `mcp_servers[].url` and the vault credential's `mcp_server_url` are both normalized first, with scheme and host put in lowercase and any default port or trailing slash removed.